**Troubleshooting: credentials on a Claude Tag self-hosted Agent Proxy**

A self-hosted Agent Proxy adds credentials to requests from Claude Tag sessions that run in a self-hosted environment.

**Symptom: the custom connector form has no "Use secret references from your self-hosted agent proxy" checkbox.**

The checkbox, which lets you enter the id of an entry in the proxy's secrets file instead of a secret, depends on three things:

1. At least one of the organization's self-hosted environments has an Agent Proxy key that is neither revoked nor expired.
2. You have permission to manage the whole organization.
3. You are adding a credential to a bundle or replacing a bundle credential's secret.

When permission is the missing piece, ask someone who has it to save the credential. Don't work around the problem by putting the id in the value field: the form saves that text as the secret itself.

**Symptom: requests using an OAuth sign-in or a saved key are refused.**

Check whether the proxy is set to refuse secrets from your organization's settings. In its default state it accepts them. For a private key or Google Cloud service account key, it gets a token made from the key, whose lifetime the provider sets, while the key remains with Anthropic. For a service your organization signed in to with OAuth as a bundle credential, it gets the access token.

With refusal turned on, Anthropic refuses requests through that proxy that need those tokens, as well as requests that need saved secrets or header values set in a rule. The setting leaves credentials that use a secret reference working, and the proxy continues to get the Anthropic API tokens it keeps for runners and sessions.